Two teammates at a game studio compare logs from similar long asset builds. Both had Claude Code working toward a `/goal` condition while the build ran in the background. On Wei's machine, Claude was asked about the build at widening gaps. On Farah's older install, the same request kept arriving at the ends of turns on a roughly 30-minute rhythm.

These requests are check-ins, in which Claude Code asks Claude to review background tasks that are delaying the goal. The difference comes from the version. Before Claude Code v2.1.239, only idle check-ins, the ones Claude Code starts by itself in an idle interactive session, backed off to longer intervals. A check-in delivered at a turn end recurred at the first interval, 30 minutes by default.

From v2.1.239, both kinds back off, doubling up to four times the first interval. Updating gives Farah the behavior that Wei sees.